A query to `/v1/compliance/activities` that names no page size receives at most 100 entries, and no single response can exceed 5,000. The most recent entries lead, and activity ID serves as the tiebreaker for equal `created_at` values. In Anthropic's Compliance API Activity Feed, the query parameter that controls this per-response cap is `limit`.